**Does `x-request-id` hold an Anthropic identifier or something OpenAI-style?**

*I've used OpenAI for years and always record `x-request-id`. After switching my client's base URL to `https://api.anthropic.com/v1/`, the header still shows up. I assumed it was a placeholder and that the real Claude ID lives somewhere else.*

It is the real one. On calls made through the Claude API's OpenAI SDK compatibility layer, `x-request-id` is fully supported and its value is the Claude API request ID. There it takes the place of the `request-id` header, so you have no second header to hunt for. Your existing logging can stay as written. Only code that looks specifically for `request-id` needs to read `x-request-id` when the call goes through the OpenAI SDK.